`->beta` is absent from two clients in the Anthropic PHP SDK through at least version 1.22.0: `MantleClient` for Amazon Bedrock and `Foundry\Client` for Microsoft Foundry. This matters for refusals, because `RefusalFallbackMiddleware`, the SDK's automatic retry for refused Claude requests, acts on `->beta->messages` calls. On those two clients the developer writes the retry, where `$fallbackModel` below holds the provider's ID for the second model.

```php
$message = $client->messages->create(model: $model, maxTokens: 16000, messages: $messages);

if ($message->stopReason === 'refusal') {
    $message = $client->messages->create(model: $fallbackModel, maxTokens: 16000, messages: $messages);
}
```